A stage lighting designer's assistant plans cues for a whole musical. One reply ends with a `stop_reason` of `max_tokens` before any cue list appears. The app appends the partial reply to the history, sends it again, and gets a 400 `invalid_request_error` from the Claude API:

```text
messages.{i}: The final block in an assistant message cannot be `thinking`.
```

Thinking, the reasoning that Claude does before it answers, counts toward `max_tokens` together with the text. The limit arrived during the reasoning, so the saved assistant message ends in a thinking block. A request can't end with such a message.

Either of two fixes clears the error. Add a `user` message after the cut-off message, or remove the cut-off message and send the request again with a higher `max_tokens`. A limit that fits the answer alone is often too small once Claude thinks about a hard request.